**What an app must supply to join a Zoom Video SDK session on Windows**

Joining a session takes a session name, a user name and a JWT token, while a session password may be left out. The Zoom plugin's Windows API reference in Anthropic's knowledge-work-plugins repository names the required fields `sessionName`, `userName` and `token`, and the optional one `sessionPassword`. Each is a `const zchar_t*` member of `ZoomVideoSDKSessionContext`, which the main interface `IZoomVideoSDK` receives in this method:

```cpp
virtual IZoomVideoSDKSession* joinSession(ZoomVideoSDKSessionContext& params) = 0;
```